A paraplanner building an alternatives brief notices that CAISey, CAIS's assistant, first asked which family was meant and then gave positions without their lockup terms. She worries that clearing up the name used the only extra question available.

It did not. In Anthropic's Claude for Financial Advisors plugin, `providers/cais/ask-caisey.md` says the reply naming the household is not the read's follow-up. Once CAISey has answered, Claude may still ask once more for the fields it left unstated. Such a thread can therefore take three calls: the question, the reply and the follow-up. For an alternatives brief the follow-up reads as below, where `{missing}` is the unstated fields in plain words:

```
For the same positions, please give {missing}. Please name the household you are answering about.
```

All three calls go in the same thread, one after another.